**Q: I want the smallest possible starting context, so my plan is to loop over my whole `tools` array and mark everything as deferred. Any problem with that?**

There is one. With the tool search tool on the Claude API (Claude 4.5 and later models), a minimum of one tool has to remain non-deferred, meaning it lacks `defer_loading: true`. Normally that tool is the search tool itself, and you should never set the flag on it. Have your loop skip the `tool_search_tool_regex_20251119` or `tool_search_tool_bm25_20251119` entry.

The starting context stays small anyway. At first it holds just the tool search tool plus whichever other tools you left non-deferred. Everything else arrives after a search discovers it.